A veterinary-supplies wholesaler launched an internal "try Claude" campaign on April 1, 2026. The marketing developer wants two signs of uptake since that day, new conversations and uploaded documents, and has been running a separate query for each and merging the results by hand.

One request to the Compliance API Activity Feed covers both. `activity_types[]` is repeatable, so it is passed once per type, and `created_at.gte` sets the earliest time to include.

```bash
curl --fail-with-body -sS -G \
  "https://api.anthropic.com/v1/compliance/activities" \
  --data-urlencode "activity_types[]=claude_file_uploaded" \
  --data-urlencode "activity_types[]=claude_chat_created" \
  --data-urlencode "created_at.gte=2026-04-01T00:00:00Z" \
  -H "x-api-key: $ANTHROPIC_COMPLIANCE_ACCESS_KEY" \
  -H "anthropic-version: 2026-10-21"
```

Results come newest first, up to 100 per response by default, and the key needs the `read:compliance_activities` scope. The feed does not backfill chats or uploads, so the Compliance API must already have been enabled on April 1 for the window to be complete.